A Transcript, in Anthropic's beta Enterprise Frontier Safeguards (EFS) offering for Zero Data Retention, is the readable copy of a prompt and response. Requests made through the Claude Batch API have no Transcript. As a result, the customer's team can't review batch requests. This applies to organizations that are able to use the Batch API in an EFS workspace; some organizations can't use it there.